Ingrid manages clinical programs at a company testing a battery-powered nerve stimulator placed under the skin. A colleague asks what happens to someone who quits the trial with the hardware still inside them. For studies of implantable devices, Section 7.2 of the NIH/FDA clinical trial protocol template in Anthropic's anthropics/healthcare repository says the protocol should include a discussion of any pertinent information that will be provided to withdrawn or discontinued participants. Its examples are whether and how the device can be removed, how to replace batteries, how to obtain replacement parts, and who to contact. The instruction covers people who withdraw on their own and those whom an investigator discontinues. Ingrid drafts a passage under 7.2, Participant Discontinuation/Withdrawal from the Study, setting out what departing participants will be told on each point.